`owner`, `membership_admin` and `primary_owner` are the three administrative roles in a Claude Enterprise organization, and the Admin API leaves them alone. A member who holds one cannot have their role changed and cannot be removed through the API. None of the three can be handed out through it either: `POST /v1/organizations/users/{user_id}` returns 400 both when asked to assign an administrative role and when aimed at a member who already has one. These roles are managed in claude.ai organization settings.